The Zoom Meeting SDK (Windows) skill, part of the partner-built Zoom plugin in the anthropics/knowledge-work-plugins repository, describes two fundamentally different ways to build a custom meeting UI. The first is SDK-rendered and centers on `ICustomizedVideoContainer`. The second is self-rendered and uses `IZoomSDKRenderer` together with raw data. Each of them requires Custom UI mode, turned on with `ENABLE_CUSTOMIZED_UI_FLAG`. What separates them is who renders the video: the SDK in the first case, the application in the second.